If your Kubernetes cluster runs SPIRE, the API server is not the issuer for Claude API Workload Identity Federation (WIF). That role goes to the SPIRE OIDC Discovery Provider, under the setup called WIF with SPIFFE. Without SPIRE, look up the provider-managed issuer URL on AWS EKS, Google Cloud GKE or Azure AKS, or take whatever URL the cluster reports on other distributions and providers. All Kubernetes distributions share the underlying native mechanism, the projected service account token.